# Hide Claude's thinking or stop it? A decision guide for chat interfaces

A chat product whose users should see only the answer has two different controls in the Claude Messages API `thinking` field. One removes the thinking text from the response, and the other prevents thinking.

**Choose `display: "omitted"` when the reasoning is wanted but its text is not.**

```json
{"thinking": {"type": "adaptive", "display": "omitted"}}
```

Reasoning blocks and progress update blocks come back empty. A stream sends no thinking text, so the answer begins sooner. This value needs no beta header. It also saves nothing on the bill, because `display` changes neither what Claude generates, what is billed, nor the signature. The value can change between requests, so a debug mode may switch to `"summarized"`, also header-free, which fills both kinds of block with summary text and offers no way to tell updates from reasoning.

**Choose `"disabled"` when no thinking should happen and the model permits it.**

```json
{"thinking": {"type": "disabled"}}
```

This type takes no other fields. Among models that think adaptively by default, Claude Haiku 5.5 and Claude Opus 5 accept it at `low`, `medium` or `high` effort and return a 400 error at `xhigh` or `max`. Claude Sonnet 5 accepts it without that limit. None of the three accepts `"enabled"`, the extended thinking type.

**Do not combine them.** Sending `display` with `"disabled"` or with `"between_tools"` produces a 400 error.

**Handle a missing block.** When Claude skips thinking, the response contains no thinking block under any `display` value, so the interface should not assume one exists.